**Symptoms the Claude Code setup checkup looks for**

A leftover or duplicate install, a `PATH` problem, a settings file that cannot be parsed, or a newer version waiting on your release channel are all installation matters that one Claude Code checkup examines. The same checkup weighs unused skills, MCP servers and plugins against their context cost and looks for slow hooks. If read-only commands keep being denied, it offers to pre-approve them, and it also offers auto mode as the default permission mode. You start it by typing `/doctor` at the prompt.